# Design note: how checksums follow Claude Desktop's SSH programs from download to host

Preinstalling the remote server and Claude Code for Claude Desktop SSH remote sessions splits the work between two machines. A Linux machine with `curl`, `gpg`, `zstd` and `jq` downloads from `downloads.claude.ai`, and the Linux SSH hosts receive copies without needing to reach that address. Checksums link the two ends.

On the download machine, the administrator first verifies Anthropic's signature on Claude Code's `manifest.json`. The files are then compared with the manifests, where `HELPER_BUILD` and `CODE_BUILD` name the builds, such as `linux-amd64` and `linux-x64`:

```bash
jq -r --arg b "$HELPER_BUILD" '.platforms[$b] | "\(.checksum)  claude-ssh.zst\n\(.binarySha256)  server"' helper-manifest.json | sha256sum -c
jq -r --arg b "$CODE_BUILD" '.platforms[$b] | "\(.checksum)  claude"' manifest.json | sha256sum -c
sha256sum server claude
```

Success reads `claude-ssh.zst: OK`, `server: OK` and `claude: OK`. The two manifests give different assurance: the remote server's is unsigned, so a match means only that the copy equals what the site served. The administrator keeps the last command's two checksums.

Between download and host, the files must not change. Any packaging step that strips or rewrites programs has to be turned off.

On the host, an SSH user in `sh` runs `stat -c '%U:%G %a %n'` on `/`, `/usr`, `/usr/libexec`, `/usr/libexec/claude-desktop-ssh`, its inner folders and both files, then `sha256sum` on both files. Every line needs `root:root` and mode `755` or `555`, though `/`, `/usr` and `/usr/libexec` may be stricter if SSH users can enter them. The checksums must equal the kept pair. A difference means that neither file is run until it is corrected and rechecked.

Execution comes last. With `P=/usr/libexec/claude-desktop-ssh`, `HELPER` set to the remote server's version and `CODE` set to Claude Code's, each command prints its version:

```bash
"${P:?}/srv/${HELPER:?}/server" --version
"${P:?}/ccd-cli/${CODE:?}" --version
```